# Hallucination and the three basic defenses when prompting Claude

A hallucination is generated text that is factually wrong or that doesn't agree with the context the model was given. No language model is immune: the most advanced ones, Claude included, sometimes produce such text. For a developer building on the Claude API, the cost is reliability, because an AI-driven solution that occasionally states false things is harder to trust.

Three basic strategies address the problem, and all three are applied through the prompt.

**Permission to be uncertain.** The prompt tells Claude explicitly that "I don't know" is an acceptable answer. This one change can cut false information drastically. An analyst asking Claude to assess a merger and acquisition report might close the request with this sentence:

```text
If you're unsure about any aspect or if the report lacks necessary information, say "I don't have enough information to confidently assess this."
```

**Direct quotes as grounding.** Claude first extracts word-for-word passages from the document and only afterward does the requested work. The technique is meant for tasks with long documents, those above 20k tokens, and it anchors the response in what the text actually says.

**Citations.** Claude names a quote and a source for every claim that it makes. The response then becomes auditable, since a reviewer can follow each statement back to the material that supports it.

The strategies act at different points in a task. Permission to be uncertain covers the case where the needed information is missing, quote extraction happens before the main work begins, and citations make the finished answer checkable.